**`output[:200]` and the rest of `execute_and_log`**

`output[:200]` limits the logged output to its first 200 characters in `execute_and_log`, a Python audit wrapper for the Claude API bash tool (`bash_20250124`). The wrapper logs the command, runs it with the application's `session.execute_command`, logs the shortened output, and returns the full output. Records go to `stderr` by default, so keeping them requires a file or logging pipeline.

```python
import logging

logging.basicConfig(level=logging.INFO, format="%(asctime)s %(message)s")


def execute_and_log(session, command):
    logging.info("command=%r", command)
    output = session.execute_command(command)
    logging.info("output=%r", output[:200])  # first 200 characters
    return output
```